Anthropic's five retained-data roles are created only after a customer-held Enterprise Frontier Safeguards (EFS) S3 bucket is configured. Working backward from the roles, Terraform has already applied the bucket policy, four inventories, the lifecycle rules, default `aws:kms` encryption with the file's own key and `bucket_key_enabled = true`, `Enabled` versioning, a public access block with all four settings `true`, and, first of these, `BucketOwnerEnforced` ownership. A chain of `depends_on` arguments fixes that order. Each resource ahead of the roles also carries `prevent_destroy = true`, which guards it only as long as its block is still in the file.